**Q: I came across something called Claude Code Setup while browsing claude.com. What is it for?**

Claude Code Setup is a plugin listed in the Claude marketplace on claude.com. Its job is to analyze your codebase and recommend Claude Code automations tailored to that project. To do this, it examines three things: how the project is structured, which dependencies it has, and what patterns appear in it. From that analysis it suggests the integrations it considers most valuable for your development workflow, such as hooks, skills, MCP servers and subagents. The suggestions depend on the particular codebase it looked at.